Twenty-nine days after creation is the window a developer has for collecting the output of an asynchronous batch on the Claude API. An application that needs the responses for longer has to retrieve them inside that period and keep its own copy. This availability window applies to results from the Message Batches API, the service that processes Messages API requests in batches.